**Rework and misaligned intent in AI-assisted development**

A team that adopts AI coding tools might count its costs in tokens, or might worry mainly about the quality of the model. The webinar "Plan First, Ship Faster: How CodeRabbit Built Agent Orchestration on Claude" argues for a different accounting. In its view, the largest cost of AI-assisted development is neither tokens nor model quality. The largest cost is rework that comes from misaligned intent, the situation in which a developer means one thing and an agent builds another.

The webinar's page separates speed from alignment in one sentence: "AI coding tools helped engineering teams ship faster, but faster doesn't mean aligned." The first half grants that the tools delivered speed. The second half says that speed alone does not show that the result matches what was wanted.

Evidence for the argument comes from CodeRabbit's own experience. According to the page, CodeRabbit saw over millions of code reviews that code generated by AI had 1.7x more issues than human-written code. The page adds that most of these issues could be traced to the mismatch between the developer's meaning and the agent's output.

CodeRabbit's design follows from that diagnosis. Its orchestration layer, built on Claude, includes a planning agent. The planning agent decomposes issues, breaking them down into structured plans, and it validates each plan before the handoff to coding agents. Validation therefore takes place while the work is still a plan, ahead of the stage at which coding agents act on it.